**Q: Two things, TypeScript Agent SDK: how do I remove a session, and how do I find out that mirroring to my session store failed?**

Both arrived in version 0.2.113 of the Claude Agent SDK for TypeScript. To remove a session, call `deleteSession()`, which deletes it from disk or from a `SessionStore`, the external storage used by the alpha `sessionStore` option for mirroring transcripts.

For failures, watch for `SDKMirrorErrorMessage`, a member of the `SDKMessage` union identified by `subtype: 'mirror_error'`. It is emitted when a `sessionStore.append()` batch fails. Version 0.2.119 then changed the timing: `SessionStore.append()` failures were retried up to 3 times with short backoff before the batch was dropped and `mirror_error` emitted. Version 0.3.352 added `code: 'SESSION_NOT_FOUND'` to the error that `deleteSession()` throws for a session that was not found.